**Q: I've connected Gmail to Anthropic's Small Business plugin. That's enough for both writing outreach and handling incoming inquiries, right?**

Only for the first. The `outreach-composer` skill requires Gmail or Microsoft 365 for its connected path, so Gmail covers it. Apollo, Clay, HubSpot and Mailchimp are optional additions. With nothing connected, it runs draft-only and you paste the text wherever you want.

The `speed-to-lead` skill needs more: HubSpot plus Mail, a category that either Gmail or Microsoft 365 satisfies. Gmail alone therefore doesn't open its connected path. Calendar and RingEx Chat are optional for it. Until you add HubSpot, you can still use `speed-to-lead` through its fallback, which works from inquiries that you forward or paste in.